**Q: `MFG_LABOR_RATE` is already set on our machine, but I typed a newer figure during Claude for Manufacturing onboarding. Which one does it keep?**

The environment variable stays in charge. When a rate typed into step 10 of the `onboarding` skill is already set in the environment, the plugin does not store the typed figure, does not put it in the approval draft and does not repeat it back. The skill tells you, by name, that the variable is set and wins, and that the variable is where the rate changes. To apply your newer labor figure, change `MFG_LABOR_RATE` in the environment your Claude session runs in.